Three updates from Clara's `acceptEdits` session are waiting in a terminal that she runs without permission prompts. She is about to switch that terminal to a mode that prompts and wonders whether the waiting updates need to be sent again.

They don't, provided they are still held. With no `crossSessionInbound` value applying, Claude Code's cross-session messaging sorts sessions into two permission-mode classes, bypassing and prompting, and a bypassing session holds messages from a sender that isn't also bypassing. If a session's class changes while messages are held, Claude Code re-applies the inbound rules, delivers the messages those rules now accept, and shows a notice.

Once Clara's terminal is in the prompting class, messages from a prompting sender are accepted, so her three are delivered. Timing matters: an unanswered approval dialog drops its message after the `dialogExpiry` deadline, five minutes by default.